Deleting one vault that contains two credentials yields three webhook events in Claude Managed Agents (beta): a vault-level event plus one per credential. Archiving works the same way. A handler therefore should not assume that someone touched a credential individually whenever a credential event shows up, since the action may have targeted the end user's whole vault. The pairs are `vault.deleted` with `vault_credential.deleted`, and `vault.archived` with `vault_credential.archived`.